# Test plan for a resume helper

This plan covers a Python helper that decides whether and how to continue a paused turn with Resumable Messages, the Claude API beta behind the header `resumption-2026-10-08`. The detection logic under test, where `paused` is a response:

```python
resumption = None
if details := paused.stop_details:
    match details.type:
        case "max_tokens" | "server_timeout" | "pause_turn":
            resumption = details.resumption

should_resume = bool(resumption and resumption.type == "available")
```

**Detection**

| Case | Expected result |
|---|---|
| `stop_details` is empty | No resuming request |
| Type is one of the three matched values, resumption type is `available` | Resuming request is sent with `resumption.token` |
| Type matches, resumption is missing or has another type | No resuming request |
| Type is outside the three values | `resumption` stays `None` |

**Building the resuming request**

| Case | Expected result |
|---|---|
| No block of the turn is complete yet | `messages` is identical to the previous request, and only the token is added |
| `content` ends with a complete `tool_use` block | The block is returned, and no `tool_result` follows it |
| An earlier response of the turn returned a `container` | The container ID is included |
| Comparison with the previous request | Differences appear only in fields that are allowed to change |

The first row of the second table checks the `if paused.content:` guard that stands before `messages.append({"role": "assistant", "content": paused.content})`.

**Streaming**

Assert that every request is streamed, as other long requests are. The helper also accepts responses from a component that assembles them from raw stream events. Feed that component a block that closes with `incomplete: true`, and assert that the block is absent from the `content` it produces.